`ProspectorCompany` is the Common Room object type for net-new companies, and it is the likely choice when a user asks for companies that are new to them. The Common Room plugin's Prospector usage guide illustrates this with two requests: "Find fintech companies in London I haven't talked to" and "Find new companies matching our ICP", where ICP means ideal customer profile. The plugin is partner-built and sits in anthropics/knowledge-work-plugins.